**I removed a marketplace in Claude Code and the output said it uninstalled two plugins. I still need one of them! How do I get it back?**

Add the marketplace again with `claude plugin marketplace add`, then reinstall the plugin you want. The command you ran was of this form:

```bash
claude plugin marketplace remove your-marketplace
```

It reports `Successfully removed marketplace: your-marketplace` (a terminal drops the word `Successfully`). Whenever plugins get uninstalled along the way, it names them beneath a line like `Also uninstalled 2 plugins from this marketplace:`, so that list tells you what to reinstall. Removal from the last declaring scope also deletes those plugins' saved options, secrets and data where Claude Code can.